When a file in Anthropic's Bio-Research plugin needs to point at a tool without fixing which product the user has connected, it writes a placeholder in the form `~~category`. A reference to a literature source appears as `~~literature`, and that could resolve to PubMed, bioRxiv, or some other literature source offering an MCP server. The plugin is kept in the bio-research folder of the anthropics/knowledge-work-plugins repository on GitHub.